**Adverse event fields in Anthropic's clinical trial protocol skill**

Anthropic's clinical trial protocol skill lists nine fields to document for each adverse event (AE):

- AE term: the participant's words, then translated to medical terminology
- Start date
- Stop date
- Severity: Grade 1-5 under the Common Terminology Criteria for Adverse Events (CTCAE)
- Seriousness: whether serious adverse event (SAE) criteria are met, yes or no
- Relationship: Not Related, Unlikely, Possible, Probable or Definite
- Action taken
- Outcome: resolved, resolved with sequelae, ongoing or fatal
- Treatment given for the AE